**Q: So I heard Chat in Claude Desktop on third-party (3P) is pretty locked down. Does that mean it can only answer in text? I'd love to get an actual document out of it.**

A: You can get real files. Every Chat conversation in Claude Desktop on 3P has its own scratch directory, a working directory that belongs to that one conversation. Claude can create and edit files there, including documents, data files, and HTML artifacts, and then offer them to you for download or preview. Ask for a draft as a document, for example, and Claude can write it to the scratch directory, revise it as you give feedback, and hand it over. The files you attach remain read-only.